"Queued. The proof will follow." That is what a photo-book app's layout tool sends back to `claude-opus-5-6` at once, and the developer expects to deliver the finished proof for the same call several minutes afterward.

Wording alone doesn't keep a call open on the Claude Messages API. A first `tool_result` with no `status` is a final result, whatever its `content` says, so that call accepts no late results. A late result is a further `tool_result` for an earlier call, sent when the work is ready.

Async tools cover this case. Of the three `status` values, `running`, `completed` and `failed`, only `running` makes a call async; the other two end it. The first result must look like this JSON:

```json
{ "type": "tool_result", "tool_use_id": "toolu_01", "status": "running", "content": "Layout is still running. Job ID: book-58." }
```

The request also needs the wait tool, `{ "type": "wait_20261101", "name": "wait" }`, in `tools`.